A plugin's `CLAUDE.md` is required reading before a contributor edits any skill in that plugin, according to the workflow notes of the Claude for Legal contributing guide. Four parts of the file matter for the edit: the practice profile, the integrations table, the shared guardrails and the decision-posture statement. All of them shape what the skill should say and what it should omit.